A worker on a hard mathematics problem starts fresh and is shown just two things: the problem statement and the one question assigned to it. Each question, or query, is written by a judge to be self-contained. Limits apply to the volume of this work: until the escalation round ESC_ROUND arrives, a round holds no more than WAVE queries, and the whole problem gets at most MAX_ROUNDS rounds. This is how the siege skill in the math-proof plugin for Claude Code distributes its work.